**Three kinds of clinical data work: Commure, Carta Healthcare and Flatiron Health**

Among the customers quoted on Anthropic's healthcare solutions page, three describe using Anthropic's models on clinical information, each in a different way: writing it down, drawing data out of it, and studying it. What follows are the executives' own claims.

**Writing the record.** Commure works on clinical documentation. Its Chief Technology Officer, Dhruv Parthasarathy, said that Claude's suite of LLMs (large language models) lets Commure deliver the quality needed to automate that documentation at scale. He put the benefit at millions of clinician hours saved annually, with focus returned to patient care.

**Extracting from the record.** Carta Healthcare works on clinical data abstraction, which means pulling data out of a patient's medical record. Andrew Crowder, its VP of Engineering, said the company implemented Anthropic models via Amazon Bedrock and that this route "has allowed for rapid and secure deployment of the newest models." He credited it with unlocking Carta's hybrid intelligence AI system, which he said is turning into a complete re-invention of understanding a patient's medical record.

**Questioning the data.** At Flatiron Health the users are researchers. Chief Technology Officer Allison Candido said: "For the first time, our researchers can truly converse with our datasets". She listed three activities: scrutinizing treatment patterns, understanding real-world disease trajectories, and generating novel insights that weren't accessible before.

The intended beneficiaries differ as well. Parthasarathy spoke of clinicians' time, Candido of what researchers can learn, and Crowder of how quickly and securely new models can be deployed.